**Java, tool runner, long document to cache. What's the return statement?**

Inside the function of a `BetaRunnableTool`, which the Claude Java SDK's tool runner (beta) executes when Claude calls the tool, return a list holding one text block with cache control attached:

```java
String largeResult = "..."; // a long document worth caching
return BetaToolResultBlockParam.Content.ofBlocks(List.of(
    BetaToolResultBlockParam.Content.Block.ofText(
        BetaTextBlockParam.builder()
            .text(largeResult)
            .cacheControl(BetaCacheControlEphemeral.builder().build())
            .build())));
```

Reading from the inside out, `BetaTextBlockParam` holds the text and the prompt caching marker, `Block.ofText` wraps it as a content block, and `Content.ofBlocks` turns the list into the tool's result. The marker goes on the inner block because the Java runner does not currently support `cache_control` on the outer `tool_result` block.